Wrong dates, wrong channels or a change of theme can throw away the API calls, time and attention spent on 10 or more Canva designs. An owner might say, after 12 posts are already designed, that they wanted nothing the week of the 15th. Such problems are cheapest to catch on the calendar, so Claude is told to show the calendar table and hold every Canva call, including `POST /autofills`, until the owner says "looks good." Anthropic's canva-creator skill (small-business plugin) names this step Checkpoint 1.